**Telling whether a connector is switched off**

Olu maintains a status board for his Claude Enterprise logistics team. To mark a connected server as off, his script scans its permission rules and flags it whenever any tool is blocked, which mislabels servers that merely restrict one tool.

The Connectors API (beta, Claude Enterprise organizations only) has a direct answer. Each connector from `GET /v1/organizations/connectors`, called with `anthropic-beta: ce-connectors-2026-09-16`, carries `enabled`, the owner's on/off switch. It is false exactly when the connector's `tool_policies`, the per-tool limits on what members may allow, has a `*` entry (the connector-wide default) of `blocked`:

```json
"enabled": false,
"tool_policies": [
  {"max_permission": "blocked", "tool_name": "*"}
]
```

A `blocked` entry for one named tool leaves `enabled` true. Olu reads `enabled` instead, or passes the query parameter `enabled=false` to list only the switched-off connectors.